**`build.gradle.kts` dependencies for the Kotlin MCP client**

The `build.gradle.kts` file of the Kotlin client in the Model Context Protocol (MCP) "Build an MCP client" tutorial declares four dependencies, all resolved from `mavenCentral()`. They are `kotlin-sdk` 0.16.0, `ktor-client-cio` 3.2.3, `anthropic-java` 2.15.0 and `slf4j-simple` 2.0.17. The latest versions can be checked on the releases page of the modelcontextprotocol/kotlin-sdk repository on GitHub.

```kotlin
val mcpVersion = "0.16.0"
val ktorVersion = "3.2.3"
val anthropicVersion = "2.15.0"
val slf4jVersion = "2.0.17"

repositories {
    mavenCentral()
}

dependencies {
    implementation("io.modelcontextprotocol:kotlin-sdk:$mcpVersion")
    implementation("io.ktor:ktor-client-cio:$ktorVersion")
    implementation("com.anthropic:anthropic-java:$anthropicVersion")
    implementation("org.slf4j:slf4j-simple:$slf4jVersion")
}
```